**Q: Total beginner here. I have a list of criteria a finished deliverable must meet. Can Claude Managed Agents check the agent's work against it and have it try again?**

Yes. The feature is called an outcome: an iterate loop graded against a rubric, which is your list of criteria. You start it with the `user.define_outcome` event on a session. A grader assesses the agent's work, and the evaluation shows up in the session's events under names matching `span.outcome_evaluation_*`, which are the ones to watch if you want to follow the grading.

Outcomes are part of the Claude Managed Agents beta, enabled by the `managed-agents-2026-04-01` header that the SDK sets automatically on session calls. As with any session, the agent has to be created first.